Friday's release checklist for a florist's order-taking chatbot has a shortcut: skip the test suite when only the middle number of a dependency's version changes. This week that dependency is the Anthropic Go SDK, which the chatbot uses to call the Claude API.

The shortcut assumes a guarantee that this package doesn't give. The Anthropic Go SDK generally follows SemVer (semantic versioning) conventions, and backward compatibility is taken seriously. Even so, certain backward-incompatible changes may be released as minor versions. They fall into two groups:

1. Changes to library internals that are technically public but not intended or documented for external use.
2. Changes that aren't expected to affect the vast majority of users in practice.

The second group can still touch an unusual project, so the team removes the shortcut for this package and runs its tests on minor upgrades too.